Before moving a restaurant supply ordering agent from Microsoft Foundry to Amazon Bedrock, an engineer wants to know whether its running commentary between tool calls will survive the move. The agent uses `claude-opus-5-5`.

That commentary comes from progress updates, which are in beta everywhere they are offered: the Claude API, Amazon Bedrock, Amazon Bedrock (bedrock-runtime), Claude Platform on AWS, Claude Models on Google Cloud (both Anthropic managed and Google managed) and Microsoft Foundry. Both ends of the migration are covered.

If the new deployment uses bedrock-runtime, the beta travels in the request body, inside the `anthropic_beta` array:

```json
{
  "anthropic_beta": ["thinking-display-updates-2026-08-18"]
}
```

Thinking `display: "updates"` needs that beta and returns a 400 `invalid_request_error` without it. Progress updates are eligible for zero data retention (ZDR), with restrictions that apply to Covered Models.